**Decision Guide: Keep, Revise or Drop a Draft Evaluation Question**

The MCP Server Evaluation Guide in the mcp-builder skill (Anthropic's anthropics/skills repository) asks for a set of 10 human-readable questions that an LLM answers using an MCP server's tools. The checks below apply its rules to one draft question at a time.

**Does answering it change anything?** If the question instructs or requires modifying state to reach the correct answer, drop or rewrite it. The guide permits only read-only, independent, non-destructive and idempotent operations.

**Does it lean on another question?** A draft that needs another question's answer, or that assumes write operations from processing another question, breaks the independence rule and has to be made self-contained.

**Could the answer change over time?** Questions must be designed so that the answer does not change. Counting the members in a channel, the replies to a thread or the reactions to a post relies on dynamic current state, and the guide lists all three as things not to count.

**Would a straightforward keyword search solve it?** If so, revise it. Remove specific keywords taken from the target content and substitute synonyms, related concepts or paraphrases. The revised question should require multiple searches, analysis of multiple related items and extraction of context before the answer can be derived.

**Is the answer already known to the author?** Each question should be answerable with a single verifiable value identified in advance.

A draft that passes these checks should also be realistic, clear and concise, unambiguous, and complex enough to need potentially dozens of tool calls or steps.